In a food delivery company's coding agent, finished work has started to vanish. The developer changed the tool that launches a subagent (a helper agent) so that it returns immediately, leaving Claude Fable 5.1, the lead agent, free to continue. The helpers complete their jobs, yet the lead never mentions what they produced.

The launch call can no longer carry the result, because it returns before any result exists. The harness, the code that manages the conversation, has to deliver it another way: once a subagent's result is ready, pass it to the lead in a later `user` message. The lead should also have a separate tool it can call to wait for a result. With these pieces together, coding tasks finish sooner on average at similar quality, token usage, and cost, although Claude Fable 5.1 still often chooses to wait.